Debugging one misbehaving note is easier when changes to other files stay out of view. A Claude Managed Agents memory store (public beta) records an immutable memory version for every mutation, and the Python SDK can list just those belonging to a chosen memory. A plain `for` loop then reads each snapshot's ID from `v.id` and its change type from `v.operation`. The filter that does the narrowing is `memory_id`:

```python
history = client.beta.memory_stores.memory_versions.list(store.id, memory_id=mem.id)
for v in history:
    print(v.id, v.operation)
```